The `/comps` command in the financial-analysis plugin of Anthropic's anthropics/financial-services repository runs in four steps. Step 1 gathers company information: a company name or ticker is used if one was provided, and otherwise Claude is told to ask "What company would you like to analyze?" Step 2 loads the `comps-analysis` skill to build the analysis. Step 3 creates the Excel output, and Step 4 delivers it. The skill is referenced in the command file like this:

```
skill: "comps-analysis"
```